# What an agent update keeps, overwrites and leaves alone

An update to an agent in Claude Managed Agents is a partial description of a change, not a full restatement of the configuration. The feature is in beta under the `managed-agents-2026-04-01` header, and some agent behavior differs on Amazon Bedrock. Predicting the result means knowing how far an update reaches into each stored value.

Metadata is the simplest case, since it merges at the level of single keys. If an agent holds `team` and `owner` keys and an update supplies only `owner`, then `owner` takes the new value and `team` is preserved. A key that did not exist is added. Removal is explicit: the key is sent with the value `null`.

The `multiagent` block, which lets an agent hand work to subagents or to dynamic workflows, also merges when the stored block and the update share the `multiagent_20261001` type. Omitted settings retain their stored values, whether they sit at the top of the block or are nested in `subagents` or `workflows`.

That merge has two limits. First, `predefined_agents`, the list of agents available for delegation, is swapped wholesale for whatever list the update carries. Second, a setting that arrives with a different `type` from the stored one, such as `{"type": "disabled"}`, replaces the stored setting, and the fields it leaves out fall back to defaults.

An update also stops at the boundary of the agent it targets. Other agents that name this one in a `predefined_agents` list are unaffected and keep pointing at the version they already referenced. Delegation moves to the new version only after the listing agent is itself updated so that its list references that version.